**I export `ANTHROPIC_API_KEY` for Claude Code in my terminal, so my cloud sessions run on that key too, right?**

No. Claude Code cloud sessions run on your claude.ai login. A credential that your local session is using, such as an `ANTHROPIC_API_KEY` environment variable, isn't what a cloud session runs on.

Some Claude Code error messages say this with the sentence `Cloud sessions use your claude.ai login.` You can meet it in a policy denial that names the credential, where Claude Code checked the policy of the organization that issued the key. It also appears in a `Cloud sessions aren't available:` message when the API didn't accept the key during the policy request. That second message can tell you to unset the variable or run in a shell without it.